`export ANTHROPIC_API_KEY="sk-ant-..."` places a Claude API key in the environment variable that the Claude SDK and the `ant` CLI read automatically. Create the key first, then substitute it for the placeholder:

```bash
export ANTHROPIC_API_KEY="sk-ant-..."
```

The command's reach is the current shell session only, and it does not set the key for every new shell. It completes the API key route for authenticating to Claude Managed Agents (beta).